**`user.id`, `user.email`, and `user.groups` in Claude Code telemetry**

These three attributes carry the developer's authenticated identity from the identity provider (IdP). In sessions signed in to Claude apps gateway through `/login`, the Claude Code CLI stamps them on each telemetry export, which lets usage roll up per developer. Claude Code emits OpenTelemetry (OTLP) metrics and logs, plus traces on an opt-in basis. Through the gateway, an organization gets these per-developer usage metrics without configuring OTEL on individual machines.